Rafael's team has just started committing Markdown specs and plans from Claude Code, and it still tracks everything in Jira. Nobody is ready to decide which side is official, yet people already struggle to find the plan that goes with a ticket.

Claude Academy's AI-native SDLC playbook sets linkage as the minimum bar. It works in both directions: all artifacts note the record ID, and all legacy records contain the commit SHA (the commit's identifying hash) of the Markdown file. Rafael has each `spec.md` and `plan.md` carry its Jira record ID, and each Jira record carry the commit SHA of the matching file. This option has two sources of truth, and the playbook calls it a good place to start when transitioning to the AI-native SDLC. The two systems can coexist so long as they are linked or one is declared the source of truth.